**My MCP server is declared in `.mcp.json`. In a Claude Code cloud session, its export tool only returns an error from the server. Shouldn't the config carry over?**

Not for tasks. If your export tool works only as an MCP task, meaning a long job that the server runs itself, the error is expected: in cloud sessions, servers from `.mcp.json` or from a plugin get no tasks, so a task-only tool returns the server's error. In the cloud, MCP tasks work with claude.ai connectors that support them on protocol revision 2026-07-28. The fix is to add a remote server as a connector instead of relying on the `.mcp.json` or plugin entry.